Hamid doesn't want to maintain a hand-written list of models for his logistics company. He lets the app pull the provider's models at launch, but he assumes this costs him control over how new conversations begin, so he's considering typing out the list after all.

He doesn't have to. In Claude Desktop on third-party (3P), leaving `inferenceModels` unset lets model discovery fill the picker from the provider's model list, when the provider and credential kind support it. Two keys still work in that setup. `defaultModelEffort` sets the effort level that the default model starts at, and `alwaysStartWithDefaultModel` starts every new chat, task, and Code session on the default model at that starting level.

```json
{
  "defaultModelEffort": "medium",
  "alwaysStartWithDefaultModel": true
}
```

Both keys apply to a discovered list as they do to an `inferenceModels` list.